**Q: How are trace files named in a Claude eval hill-climbing run? I want proposals to point at them.**

They follow this pattern, where `<vN>` is the round's variant directory, `<case_id>` identifies the eval case and `<k>` is the rep (repeat run) number:

```
<vN>/traces/<case_id>_rep<k>.json
```

Every trace that a change proposal cites as evidence comes with two things: this path and a verbatim quote of the relevant lines. A paraphrase does not replace the quote, because the exact lines and the path let the user open the file and check the claim. The runner writes a trace for every case, so the analyzer subagent that writes proposals gets only the train-split paths, never the whole `traces/` directory.